A URL block request asks Anthropic to block access to a URL that is already appearing in Claude outputs. The owner submits it by email, and it is applicable to all content types. The request has to include the information necessary to prove ownership of the URL. That proof can be an ICANN registration, a WHOIS lookup result, a domain registration payment receipt, an SSL certificate, or use of a domain-specific email address.